Dynamic DNS and internal corporate DNS are two common sources of hostnames that claude.ai MCP connectors can't use. A dynamic DNS hostname often resolves to a home network behind NAT or carrier-grade NAT. An internal corporate hostname resolves while you're on the VPN but doesn't resolve to a routable address from the public internet. Because claude.ai connects from Anthropic's servers and needs globally routable addresses, both setups commonly end in "Couldn't reach the MCP server."